After a framework upgrade, a solar installer's quoting tool moved from `/tools` to `/v2/tools/`. The developers left a forwarding rule at the old address and assumed Claude's calls would end up in the right place. The calls now fail.

Claude reaches this Model Context Protocol (MCP) server through an MCP tunnel in Claude Enterprise. The tunnel's proxy returns whatever the server responds with, unchanged, and that includes redirects. In the proxy's log, the symptom is `request completed` with status 301, 302, 307, or 308.

Correct the connector URL, the address under which the tool was added in Claude, so that it contains the final path. Here that is `/v2/tools/`, with the trailing slash included. If the logged status is 421 instead, the server is refusing the `Host` header, and its allowed hosts need the route's internal host and port.